**Q: Zoom app deeplink, which classic scope?**

There are two, and both point to the same API. Among Zoom's classic OAuth scopes, `app:deeplink:write` and `app:deeplink:write:admin` are each associated with "Generate an app deeplink", and that phrase also serves as the description of both scopes. They sit in the category named Special. This listing comes from `classic-scopes.md`, the scope reference shipped with the Zoom plugin in Anthropic's knowledge-work-plugins repository. Neither scope has any other API listed against it there.